A task that keeps progressing after the laptop lid is shut, and that can later be opened on a phone or in a browser, is running with Cowork in the cloud. In this mode of Claude Cowork, Anthropic's servers do the work rather than the local machine. Because the Claude account holds the sessions and files, desktop, web, and mobile all show the same ones.